tau2-bench retail is the benchmark on which Anthropic measured the Claude API skill's cost automation, using earlier models. In the first search, which started from Claude Opus 5, the savings were produced by lower effort and a move down one model tier. Prompt edits brought no durable gain. Anthropic also measured the first lever of `/claude-api cost-optimize`, caching: the cache breakpoints the command produced cut cost per task, and the pass rate fell by less than the spread of identical runs.